In April 2026, Caylent advanced its role as a Preferred Services Partner in the Claude Partner Network by launching a new practice. Caylent is a cloud consultancy serving more than 1,200 customers on Amazon Web Services. The practice it started that month is called Anthropic Consulting and Engineering, shortened to ACE.